Priya is building a command-line assistant for her team in TypeScript. Claude sometimes pauses to ask which framework to use, and other times it wants to run a tool, and she needs one place in her code that tells those two cases apart.

In the Claude Agent SDK for TypeScript, that place is the `canUseTool` callback in the `query()` options. It receives the tool name, so it can send `"AskUserQuestion"`, the tool Claude uses for clarifying questions, to a dedicated handler:

```typescript
canUseTool: async (toolName, input) => {
  if (toolName === "AskUserQuestion") {
    return handleAskUserQuestion(input);
  }
  return { behavior: "allow", updatedInput: input };
}
```

Here `handleAskUserQuestion` is Priya's own function that shows the questions and collects answers. The last line approves every other tool that reaches the callback, which is only a shortcut for demonstration. For calls such as `Bash` or `Write`, her real assistant would prompt the user and return allow or deny.